# Troubleshooting: a user on a self-managed seat tier can't use Claude

**Applies to:** Claude for government organizations whose users sit on a self-managed seat tier, meaning a tier the organization creates that sets allowed models and spend limits.

**Requests are refused across the tier.** Check the billing account that your organization spends from. Self-managed tiers draw from its credits, so requests are refused while it has none. The same happens when the organization has reached a spend cap.

**One user's requests are refused.** That person may have reached the tier's **Five-hour spend limit** or **Seven-day spend limit**. Both are dollar amounts per user and both are in force together, so a user well under the seven-day figure can still be stopped by the five-hour one. Requests stay refused until the limit that was reached resets.

**A user was blocked just after the tier was edited.** Spend limit changes made in the **Edit** form (**People > Tiers**, then open the tier) apply immediately to everyone on the tier. When a limit is lowered, anyone already above the new amount is blocked on their next request until the limit resets.

**Users have no model access.** Look at **Allowed models**. If it is empty, nobody on the tier can use a Claude model. Adding models takes effect immediately.

**An allowed model is missing from Claude Desktop's model picker.** The picker omits models marked **Deprecated**. Make sure that the tier allows at least one model without that mark.